A workshop platform's engineer can see controls for small-group sessions in the embedded Zoom meeting's interface, yet her code fails when it tries to open the groups. She assumed that whatever the interface shows could also be scripted.

The Zoom plugin in Anthropic's knowledge-work-plugins repository, which is partner-built, addresses this in its Component View breakout rooms reference. According to that reference, breakout rooms are a host-controlled feature. Even when the Meeting SDK's UI supports them, creating, opening or closing them programmatically often requires three things:

- the correct role, meaning host or co-host
- breakout rooms enabled for the meeting
- supported APIs for the view type in use, either Client View (`ZoomMtg`) or Component View (`ZoomMtgEmbedded`)

The engineer therefore checks the role her app joins with, whether this meeting has breakout rooms enabled, and whether her view offers the API she is calling.